Ticket sales for a community theater go through an assistant whose backend was written to process a single action per reply. The developer found several seat holds in one response, placed an off switch beside `model` and `max_tokens` in the request, and wonders whether that is the right spot.

It is not. The Claude API has parallel tool use turned on by default, so one response may contain multiple tool calls. The switch is `disable_parallel_tool_use`, and it belongs inside the `tool_choice` object, never at the top level of the request. In the Python SDK, the argument looks like this:

```python
tool_choice={"type": "auto", "disable_parallel_tool_use": True}
```

What it does depends on the `tool_choice` type. With `auto`, Claude calls at most one tool. With `any` or `tool`, Claude calls exactly one, and models without forced tool use return a 400 error for those two types.